A developer who looks for code execution in the report from `/v1/organizations/usage_report/messages` will find nothing, because the usage endpoint of the legacy Usage and Cost API leaves it out. For a Claude Console organization, the spending shows up on the cost side. Request `/v1/organizations/cost_report` and read the description field, where these charges are collected under the label `Code Execution Usage`.